Onboarding with cwc-makers, Anthropic's Claude Code plugin for the Code-with-Claude Makers Cardputer kit, finishes with the M5Stack Cardputer-Adv working as a pocket computer. In that state the device pairs with Claude Desktop over BLE (Bluetooth Low Energy). This is the last stage of the `/maker-setup` flow, coming after the firmware flash, the app install and the download-mode button press.